**Which model to test when an agent swaps tools between turns**

An agent on Amazon Bedrock adds and removes tools between requests and is about to move from Claude Mythos 5.1 to Claude Mythos 5.2. After the move, resending thinking blocks that follow such an edit gets a 400 error, which on Bedrock is a breaking change. Edits to `system` or earlier messages have the same effect. Test for these failures against `claude-mythos-5-2`. The mechanism producing the error is the prefix check.